**We already have a firewall rule that allows all internal traffic. Isn't that fine for letting our Claude Code runners reach the self-hosted Agent Proxy?**

It lets the runners through, but it can also let in far more than you intend. A broad rule that allows internal traffic can open the self-hosted Agent Proxy's listener, the port that runners connect to, to your whole network. This is one of the problems that often turns up in Agent Proxy setups. Narrow the rule so that it covers only the runners' real source range, meaning the addresses from which your runners' traffic actually arrives at the proxy.